The lead-finder skill in Anthropic's Small Business plugin warns Claude against invented buying signals. A buying signal is the reason, shown in a prospect's "Why now" field, for calling that company at this moment. The skill's bad example is:

```
Why now: Likely expanding based on industry trends
```

It describes that line as "a guess wearing the costume of a fact." The owner opens the call with the signal, so if it is wrong, the call ends immediately and the owner stops trusting every row on the list.